A founder who runs a youth sports program has worked with Claude on a funding proposal for two weeks. The draft is done and she asks, "What happens before this actually goes out?"

The grant-rfp-writer skill in Anthropic's small-business plugin sets out the step. Before submission, it tells Claude to state exactly what is going, to whom, by when, and what it commits the organization to. That summary includes the reporting burden that follows a win. The skill then tells Claude to wait for a yes and only then submit.

Timing is part of the instruction as well: the submission should go in early enough that traffic on the portal on deadline day is not a risk. The skill's reason for the pause is that a submission is binding, carries certifications, and cannot be edited after the portal closes.